**Q: I maintain a Claude Code plugin and got "has version requirements too complex to intersect". A colleague saw "has an invalid version requirement". What do we change?**

Both messages point to the version ranges declared for a dependency. Claude Code prints `... has version requirements too complex to intersect` or `has an invalid version requirement` when a range isn't valid semver (semantic versioning), or when the combined ranges can't be intersected to work out which versions they allow in common.

Correct any range that isn't valid semver. If the ranges contain long chains of alternatives joined with `||`, simplify those chains. This differs from `has conflicting version requirements`, where the trouble is that no version satisfies every range.